A language-tutoring app works on its developer's laptop under her personal Google login. For deployment, the server has to call Claude under its own non-human identity, a Google Cloud service account.

The app uses Claude Models on Google Cloud (Anthropic managed), the Claude API that Anthropic runs and that Google Cloud handles access and billing for. Access comes from IAM roles granted on the project. To let the service account call Claude, she grants it `roles/claude.user`, the Claude User role, which includes sending messages and counting tokens. With the gcloud CLI, the command is:

```bash
gcloud projects add-iam-policy-binding my-project-id \
  --member="serviceAccount:my-app@my-project-id.iam.gserviceaccount.com" \
  --role="roles/claude.user"
```

She substitutes her own project ID for `my-project-id` and her service account's address in the `--member` value. A new grant can take a moment to apply.